**Telling Claude what a block is and how it arrives**

Sending a picture to Claude involves two separate declarations: that the content is an image, and how the image reaches the Messages API. Delivery can be encoded data inside the request (`base64`), a web address (`url`), or a reference to something uploaded through the Files API (`file`). That choice is written as the `type` of a nested object named `source`, while the enclosing block declares `"type": "image"`. In Python, with `image_data` holding a base64 string:

```python
{
    "type": "image",
    "source": {"type": "base64", "media_type": "image/png", "data": image_data},
}
```

This two-level structure is the image content block.